720p video is enabled by default in Zoom Meeting SDK Web Component View, while 1080p is not. The boolean `client.init()` options behind these are `enableHD`, defaulting to `true`, and `enableFullHD`, defaulting to `false`. Two further behaviors also start switched off: automatic application of media fixes, controlled by `patchJsMedia`, and cleanup when the page unloads, controlled by `leaveOnPageUnload`. The partner-built Zoom plugin in Anthropic's knowledge-work-plugins repository lists these four as the media options.

```javascript
await client.init({ zoomAppRoot: element, enableFullHD: true });
```